The Usage area of the claude.ai admin settings is where a claude.ai organization owner raises extra usage limits. That covers both kinds that can stop Claude Tag (Claude in Slack): your individual extra usage limit, which applies in one-to-one DMs, and the organization extra usage limit, which applies in DMs and channels. If nobody raises the limit, it resets when the next usage period starts.